**How do I get a customer over to the Verification Portal?**

*My app has a user profile in the Claude API for one of my end customers. I need that customer to reach the Verification Portal. Does the API have anything that produces a link I can pass along?*

It does. The Create Action URL endpoint, part of the Claude API's beta user profiles API, creates a link that sends the profile's end customer to the Verification Portal. You call it for one specific profile with `POST /v1/user_profiles/{user_profile_id}/action_urls` and name the action in the body, `{"action": {"type": "enroll_end_user"}}`. The response includes a `url` field, and that URL is what you give to the end customer. It also includes an `expires_at` timestamp.